**Checking a crypto exchange account from a conversation**

Marisol drives deliveries during the day and trades a little crypto in the evenings. She wants to ask Claude what she holds on her exchange, which of her orders are still working, and how one particular order was filled.

The Revolut X plugin covers these questions. It is listed in the Claude marketplace on claude.com under the tagline "Manage your crypto portfolio", and the listing has an "Add to Claude" button. According to the listing, the plugin helps Claude look up the signed-in user's exchange balances and their working or finished orders. It also lets Claude inspect a single order and that order's fills.

The account lookups apply to the signed-in user, so Marisol would see her own balances and orders. The plugin does not place, replace or cancel orders, so any change to an order happens outside it.